Searching across every documentation page, reading and editing the content directly, and then shipping the changes: a listing on the Claude marketplace says Claude can do all of this after a particular plugin is connected. The sequence runs from finding the relevant page through to delivering the edit. The plugin whose listing makes this claim is Promptless, described there by the line "Search, read, and edit your documentation."